**Questions and answers: design choices in the S&P Global equity research tear sheet**

These answers concern the equity research template of the tear-sheet skill in S&P Global's partner-built plugin, published in the anthropics/financial-services repository.

*How tightly is the page packed?*
More tightly than any other tear sheet type in the skill, and the compression is meant to be noticeable. Body text drops from the global 9pt default to 8.5pt (size: 17). Section headers get 6pt of space before them in place of the global 12pt, and rules get 2pt after. Information takes priority over whitespace.

*What do the Recent Earnings Highlights contain?*
They name the quarter and date, then give three to four bullets through an investment lens. The skill favors segment-level specifics over strategic themes: which business lines sped up or slowed down, and the margin trajectory, meaning commentary on cost structure or profitability trends.

*Why does guidance come first?*
In the skill's words, guidance is "the single most actionable forward-looking data point for an analyst." Whenever management has issued forward guidance, it becomes the opening bullet with a bold "Guidance:" prefix so that it is not buried among operating highlights.

*Why is the segment breakdown only a table?*
It has to fit a one-pager. Revenue & Segment Breakdown lists Segment, Revenue ($M), % of Total and YoY Growth without a qualitative paragraph, which lets analysts see the business lines behind growth. If the tools have no segment data, it is skipped entirely, with no empty or placeholder table.

*What is removed first?*
Stock Performance, the table of 1 Month, 3 Month, YTD and 1 Year returns. The skill considers its analytical value low for equity research analysts and cuts it ahead of everything else.